`ant apply` is the `ant` CLI command that creates and updates Claude Managed Agents resources from definition files. It has a preview form and an applying form:

```sh
ant apply --dry-run -v agents/<name>.md environments/<name>.yaml
ant apply agents/<name>.md environments/<name>.yaml
```

The first line prints the full plan, every field included, and changes nothing. The second asks for confirmation and then creates the agent and its environment. After either file is edited, running the second line again updates the resources.